**How to accept the Enterprise Frontier Safeguards terms on Claude Platform on AWS**

Follow these steps to get your organization access to Enterprise Frontier Safeguards (EFS), which is in beta. If your Anthropic account team has already granted access to your organization, none of them are needed.

One check comes first. If your company holds both a Business Associate Agreement (BAA) with Anthropic and a Legacy Zero Data Retention (ZDR) arrangement, set EFS up in a new organization. Do not state that the current organization is free of protected health information (PHI), whether in the Verification Portal or through your account team.

1. In the Claude Console, open the Programs page at platform.claude.com/settings/programs.
2. Find the **Enterprise Frontier Safeguards** card and click **Accept terms**.
3. If the card has no **Accept terms** button, click **Open Verification Portal** on that same page and click **Accept terms** inside the portal. The portal can ask you to confirm the program requirements before you accept.
4. Get the PHI record in place. Acceptance alone is not enough, because Anthropic also needs a record that your organization doesn't process PHI. When the portal asks about PHI, follow its prompts. When it doesn't ask, have your Anthropic account team add the record. Once it exists, the organization can't use HIPAA readiness.

The portal's **Enterprise Frontier Safeguards** card sometimes shows a different button. **Apply** sends you to the application process. **View** indicates that your company has applied already. Open the application's page and look for **Finish setup**, which takes you to the terms. If that button is absent, wait for Anthropic's decision.